**I figured that if our GitHub organization doesn't show up on the Git providers page in Claude organization settings, the Claude GitHub App must not be installed there. Is that the only explanation?**

There's another cause worth checking. When you link GitHub for Claude Tag, single sign-on (SSO) on GitHub can hide an organization from the table in the **GitHub** section of **Organization settings > Git providers**. Look under the table, where a note counts the organizations hidden this way. To make them appear, authorize the Claude app for those organizations on GitHub. If SSO isn't the reason, add the organization by clicking **Add organization** beside the **GitHub** heading and completing the install on github.com.